Tomás coordinates training at a hotel group and is rewriting the onboarding guide for front-desk staff. He wants to see the guide while he discusses changes, and he wants the finished version to end up in Box, where his team keeps its materials.

The Box connector for Claude supports that whole loop. He can preview content beside the conversation, so the guide stays in view as he talks with Claude. He can request revisions, such as a shorter check-in chapter. When the text is right, he can save it directly to Box as a new file or as an updated one, and Claude Docs are among the files that can be saved this way. Binary file uploads and downloads require an administrator to enable the relevant Box MCP Server tools.